Guidance on typography, color theory and animation is useful to an agent while it builds web interfaces and is unneeded in its context at other times. Agent Skills handle this through progressive disclosure: the model sees just a skill's name and description, and the full instructions load when they are relevant. Anthropic's example of this behavior, activating only for web interface work, is its frontend design skill.